A volunteer programmer for a neighborhood association wants a transcription helper to enter the group's monthly Zoom meeting under a recognizable name, with no camera but able to hear everyone. The meeting-bots guide in the Zoom plugin (anthropics/knowledge-work-plugins) shows how a Meeting SDK bot joins:

```cpp
JoinParam joinParam;
joinParam.userType = SDK_UT_WITHOUT_LOGIN;
JoinParam4WithoutLogin& param = joinParam.param.withoutloginuserJoin;
param.meetingNumber = meetingNumber;
param.userName = "My Transcription Bot";  // Display name
param.psw = password;
param.isVideoOff = true;
param.isAudioOff = false;

// For own meetings: Use ZAK token
param.userZAK = zakToken;

err = m_meetingService->Join(joinParam);
```

The user type is `SDK_UT_WITHOUT_LOGIN`, and the `JoinParam4WithoutLogin` fields hold the meeting number, the display name and the password. `isVideoOff` is `true` because bots typically don't need video, while `isAudioOff` is `false` because transcription needs audio. For external meetings after Feb 2026, an OBF token goes in `param.onBehalfToken`.